`crm-analyst` is the agent included in Windsor.ai for CRM, a plugin in the Claude marketplace. The listing describes it as a "CRM analyst for Windsor.ai", where CRM means customer relationship management. It is intended for multi-step work across HubSpot, Salesforce, Pipedrive, GoHighLevel, Zoho CRM and ActiveCampaign. One example that the listing gives is diagnosing why the pipeline shrank.